**Design Note: Public by Default on the MCP Discord Server**

*Context.* SEP-994, created on 2025-07-17, is the process document that lays out how the Model Context Protocol (MCP) community communicates. It answers four needs of a growing project: consistency, transparency, efficiency and security. Transparency asks for decisions that people can see and access, while security asks for proper handling of sensitive issues. The framework balances openness with practicality, and the Discord layout shows how.

*The default.* Public channels are the normal case. They host:

- open community engagement and collaborative development
- discussions of SDK and tooling development
- Working Group and Interest Group discussions
- community onboarding and contribution guidance
- office hours and maintainer availability

*The exceptions.* Private channels are reserved for three kinds of matter:

- security incidents, such as CVEs and protocol vulnerabilities
- people matters, such as maintainer discussions and code of conduct
- coordination that requires an immediate, focused response

*The constraint.* All technical and governance decisions must be documented publicly in GitHub, whichever channel held the conversation.

*Reasoning.* Working in public maximizes transparency and community participation. Going private when necessary protects security and personal matters. Separating the channels keeps discussions organized and searchable, and it supports the goals of consistency, so that contributors know where and how to communicate, and efficiency, so that each topic reaches the most appropriate channel. Documentation requirements keep decisions preserved and discoverable.